**Keeping user content visible to an end customer's EFS reviewers**

An end customer that holds its own bucket and key under Enterprise Frontier Safeguards (EFS) on Amazon Bedrock reviews its Safety Cases, and its reviewers get transcripts with some parts removed. If the platform serving Claude inserts text from the customer's users into one of those parts, the reviewers won't see that text. The omitted parts are the platform's tool definitions and its system prompt, so user content has to stay out of the system prompt.